A file with no expiry can look two different ways in Claude Files API responses, depending on the headers sent. With the old `files-api-2025-04-14` beta header, the expiry field is left out unless the file has an expiry. Without any beta header, as when calling `client.files` in TypeScript, the field is present and its value is `null`. The field in question is `expires_at`, so code that checks it for `null` should use `client.files` with no beta header.